**The plugin list mixes company plugins with stuff people made for themselves. How do I separate them?**

Filter with `owner_type`, an optional query parameter on the List Plugins endpoint (`GET /v1/organizations/plugins`) of the Claude API. It has two values. `organization` selects Plugins in the organization's plugin marketplaces, and `user` selects Plugins in members' personal plugin marketplaces.

```
GET /v1/organizations/plugins?owner_type=organization
GET /v1/organizations/plugins?owner_type=user
```

An unfiltered request includes both groups, which explains the mix you're seeing. This endpoint is part of the Plugins API, which Claude Enterprise organizations can use. It isn't available to Claude Platform (Claude Console) organizations or to organizations that have HIPAA readiness enabled.